**Spotting an API actor in the activity feed**

An API key ID, an IP address and a user agent appear together inside the `actor` object of the sample activity returned by `GET /v1/compliance/activities` in Anthropic's Compliance API. They are named `api_key_id`, `ip_address` and `user_agent`. An activity's `actor` can take several shapes, including `APIActor`, `UserActor` and `UnauthenticatedUserActor`. The shape in the sample is the API actor, marked by `"type": "api_actor"`.